Who holds the key and bucket determines what a platform does once it has finished waiting for Anthropic to approve a customer's user profile for Enterprise Frontier Safeguards (EFS). Some customers hold their own. For those customers, onboarding has an additional task at that point, which is for the platform to set up the customer's bucket and key.